A solutions architect is writing an internal guide to agent settings and reaches a question he can't yet answer: how do you fix the geography where an agent's model runs, and can a single run use a different one?

`CMA_pin_inference_geo.ipynb`, a notebook for Claude Managed Agents in the anthropics/claude-cookbooks repository, treats this as data residency on the agent definition. The geography is pinned with `model.inference_geo`, and the notebook explains where the pin is enforced.

A workspace-level setting is involved too, so the notebook covers the pin's interplay with the workspace `allowed_inference_geos` policy. For the second half of his question, it shows a one-session geography override with `agent_with_overrides`. `CMA_operate_in_production.ipynb` also includes `inference_geo` pinning among its production setup topics.